# Worked example: checking which system prompt Claude Code sent

A developer runs Claude Code non-interactively with `-p` and `--append-system-prompt`, and wants proof that the appended instructions reached the request. OpenTelemetry traces (beta) can show this under detailed beta tracing.

She sets `ENABLE_BETA_TRACING_DETAILED=1` and `BETA_TRACING_ENDPOINT` in her shell, noting that the pair changes where logs and traces go. A `-p` session needs no allowlisting, unlike an interactive CLI session. Content-bearing attributes (`new_context`, `system_reminders`, `system_prompt_preview`, `user_system_prompt`, `tool_input`, `response.model_output`) are emitted only in this mode, and each also has a gating variable. The prompt-related ones need this:

```bash
export OTEL_LOG_USER_PROMPTS=1
```

On a `claude_code.llm_request` span she opens `system_prompt_preview`. It holds just the first 500 characters of the complete system prompt, so missing text there proves nothing.

Next she looks for `user_system_prompt`, which contains only text provided through `--system-prompt`, `--append-system-prompt`, or the `systemPrompt` SDK option. Claude Code emits it once per session instead of per request, so she searches the whole session and finds her instructions.

For the full text she reads the `claude_code.system_prompt` event. It carries the complete system prompt, truncated at the content limit (60 KB by default). Claude Code sends it the first time a session uses each distinct system prompt, and again after compaction.

Two more attributes on the request span finish the check: `system_reminders` has the text of system reminders among the request's new messages, and `response.model_output` has the model's reply.

She then unsets the detailed tracing variables. The mode is meant for debugging, and these attributes are not part of the stable span schema.